A new escalation raises the same questions each time: has this been reported before, who owns it, and what should the customer hear first? With a ticketing tool connected and triage assigned as a standing responsibility, Claude Tag covers all three. Related earlier tickets are matched to the escalation, the owning team is tagged, and an opening reply is drafted. Sending that reply stays with a support agent, since Claude only prepares the text.